**When I migrate from claude.ai/design, my chat history and my team's comments come along too, right?**

They don't. Chats and comments from standalone Claude Design can't move to Claude. They are left behind in the standalone version at claude.ai/design, and they are deleted some time after that site closes on December 14, 2026. If a conversation or comment thread holds decisions you'll want later, read through it in the standalone version before the closing date, because moving your work to Claude won't bring it across.